A developer at a travel company opens a bug against his own exporter: a voice conversation with Claude Duet seems to have lost Claude's half, and several tool steps have no data. He suspects a paging error.

The gaps match what the Compliance API returns. Its remote session endpoints cover Claude Duet in beta for Claude Enterprise organizations, under the `product_surface` value `claude_duet`, and those transcripts omit some content. The omissions include:

* Claude's side of voice calls
* Memory, internal tools, and the inputs and results of many other tools
* Helpline banners and election information banners
* Claude's earlier turns, when the session was moved from another product

The list is not exhaustive. His export should tell readers that a Claude Duet transcript is a partial record of the session.